**"It only listens on localhost"**

Yuki runs a small bridge on her laptop that connects her Model Context Protocol (MCP) client to a remote server. It listens on a port at 127.0.0.1, so she left it without any login, reasoning that nobody outside her machine can reach it.

Binding to 127.0.0.1 is not an authentication boundary. Local MCP components that listen on a port, including bridges to remote servers, development tools and locally hosted HTTP servers, are reachable by other local processes. Through her browser, they are also reachable by websites.

Such a component needs three things: real authentication, origin validation, and prompt updates when security advisories land. Yuki checks her bridge for the first two and starts watching for advisories about it. Controls on outbound traffic address a separate concern from a listening port.